Catalog lookups at a town library already run through a small tool server with its own web address and password. The developer of the library's reading-suggestion agent has been copying search results into prompts by hand and would like the agent to use that server. It is an MCP server, and Claude Managed Agents (beta) lets an agent declare one in the top-level `mcp_servers` array of `POST /v1/agents`, giving a `type` of `url`, a `name` and a `url`:

```bash
curl -X POST https://api.anthropic.com/v1/agents \
  -H "Content-Type: application/json" \
  -H "x-api-key: $ANTHROPIC_API_KEY" \
  -H "anthropic-version: 2026-10-21" \
  -H "anthropic-beta: managed-agents-2026-04-01" \
  -d '{
    "name": "Reading Suggestions",
    "model": "claude-opus-5-6",
    "mcp_servers": [
      { "type": "url", "name": "my-tools", "url": "https://my-mcp-server.example.com/sse" }
    ],
    "tools": [
      { "type": "mcp_toolset", "mcp_server_name": "my-tools" }
    ]
  }'
```

The password stays out of this body. No authentication goes in the declaration, because credentials belong in a vault, which a session attaches through `vault_ids`.